Any communication channel able to pass messages in both directions can carry the Model Context Protocol, since MCP does not depend on a particular transport. When neither of the standard options in revision 2026-07-28, stdio or Streamable HTTP, fits what a client and server need, they are allowed (MAY) to build their own mechanism, known as a custom transport.